**Q: I run a small shop and dread the bookkeeping. If I hook QuickBooks up to Claude, what can I hand off? And will it start changing things without asking me?**

A: The QuickBooks in Claude plugin, which Anthropic launched with Intuit on December 8, 2026, lets a business owner ask Claude to categorize transactions, reconcile accounts, manage bills, and draft reminders for overdue invoices. Reconciling means matching your books to your bank activity. As for your second worry, the plugin keeps you in the approval seat: Claude does the work, and you review and approve the changes before they are saved. If you ask it to categorize your shop's transactions, for example, you see what it proposes before the books are updated.